**Why does the sample URL check for Claude's browser toolset fiddle with the string before parsing it? The backslash replacement looks odd.**

The check cleans up the address first, because URLs arrive as Claude wrote them. In the example for the SDK browser toolset (beta, Python and TypeScript), a case-insensitive pattern, `[a-z][a-z0-9+.-]*:`, looks for a scheme at the start. When there is none, `https://` is prepended. Each `\` then becomes `/`, because a browser reads a backslash as a slash in a web URL. The TypeScript steps:

```typescript
const SCHEME_PREFIX = /^[a-z][a-z0-9+.-]*:/i;
const withScheme = SCHEME_PREFIX.test(url) ? url : `https://${url}`;
const parsed = URL.parse(withScheme.replaceAll("\\", "/"));
```

Python compiles the pattern with `re.IGNORECASE`, tests it with `.match(url)`, and calls `urlsplit(with_scheme.replace("\\", "/"))`. This check is an example and isn't a production policy.